Six rounds of prompt edits into a museum audio-guide writer built on Claude, the developer knows the average score rose. What she can't tell is whether the sculpture cases got better while the textile cases slipped. Her current method is opening each round's results and comparing them by eye.

The Claude Platform hill-climbing workflow (`/claude-api hillclimb`), which repeatedly changes an app and reruns a fixed eval, already has this view. The file `trajectory/scores.tsv` in the flow's working directory (by default `.claude/hillclimb/<flow-name>/`) holds one row per case and one column per round. A cell is that case's mean score on the primary metric for that round.

Reading a textile case's row from left to right shows the round in which its score dropped. The report builder generates the file from the rounds' `results.jsonl` files.